**Files API usage and billing in brief**

Files API billing splits into a free part and a paid part. The free part covers all five file operations:

* Uploading a file
* Downloading a file
* Listing files
* Getting a file's metadata
* Deleting a file

The paid part begins when a Messages request references an upload by its `file_id`. Anthropic prices the file content used in that request as input tokens.